**Q: So Level 3 in Anthropic's Claude Cowork maturity model is the point where skills start running without someone kicking them off, correct?**

Correct. A skill is a markdown file that runs the same task the same way each time, and at Level 3 you bundle skills, build your own and schedule them to run on their own. A scheduled skill can return analysis or run a daily workflow. To illustrate this, Anthropic's guide "Deploying Claude across your organization" describes a morning briefing that fires at 7:30am and pulls calendar, pipeline and overnight Slack together into one page. Level 3 is the second-highest rung; Level 4 above it creates a plugin for every department.